Can an app show users the advice that an advisor model returned to Claude Sonnet 5.6? It can't. With the beta advisor tool, the advice reaches the response in encrypted form, so any feature that relied on reading that text won't work after a migration to this model. The block that contains the encrypted advice is named `advisor_redacted_result`.